**Q: My Claude Agent SDK todo tracker sends one prompt and watches the agent work. Can I still track todos if I need to send the agent more messages while it's running?**

Yes. A basic tracker uses a single-shot `query()` call, meaning one prompt goes in and you read the resulting message stream, as in this Python loop:

```python
async for message in query(
    prompt="Build a complete authentication system with todos",
    options=ClaudeAgentOptions(env={"CLAUDE_CODE_ENABLE_TODO_TOOLS": "1"}),
):
    ...
```

The Agent SDK also offers streaming input, which sends messages to a running agent, and you can use it in place of the single-shot call. The session still needs the task-tracking tools such as `TaskCreate` and `TaskUpdate`, which `CLAUDE_CODE_ENABLE_TODO_TOOLS=1` enables on models that don't have them by default.